A new secret key for the Anthropic API comes from a short dialog in the Claude Console. To reach that dialog, open the API keys page and click Create key, then complete the fields shown. Once the key exists, copy it right away, because the Console reveals the full value only once.